Shipt's plugin listing in the Claude marketplace names two tools, Browse and Shop. They appear under the heading "Tools" with their names only and no individual descriptions. For the plugin as a whole, the listing says that Shipt helps users find available grocery retailers, browse products, build and edit a private cart, and continue checkout in the Shipt shopping experience through Claude.